On a family-history site, a user pastes in an old letter, presses send, and then types a question about it. The developer wrote a validator that refuses this history because two entries from the same person sit side by side.

That check is stricter than the Claude Messages API. Roles in `messages` need not alternate: consecutive messages with the same role are allowed, and the API combines them into a single turn. The rule worth validating is about the start of the array, whose first message must have the role `user`. This Anthropic Python SDK request is valid:

```python
import anthropic

client = anthropic.Anthropic()
response = client.messages.create(
    model="claude-opus-5-6",
    max_tokens=1024,
    messages=[
        {"role": "user", "content": "Dear Margaret, we reached the port on Sunday..."},
        {"role": "user", "content": "Which relatives does this letter mention?"},
    ],
)
```

The letter and the question count as one user turn.